The per-image limit for Claude's vision feature on Amazon Bedrock and Amazon Bedrock (bedrock-runtime) is 5 MB, measured on the base64-encoded image. Both also impose a lower total request size, which applies to the request as a whole. Claude Models on Google Cloud (Google managed) has a related constraint: its request size limit is lower than the Claude API's. All three platforms take images only as base64 sources.